Computer use and browser use differ in what Claude can draw on. The computer use tool on Claude Platform works through screenshots and coordinates alone, and it is the one to choose when a task needs a whole desktop. The browser use tool also uses screenshots, with viewport coordinates, but it adds the page's structure: the accessibility tree, elements, forms, and tabs. Browser use operates in a browser that your application runs.